**Worked example: grading one diagnosis under the On-Call Kit's replay protocol**

Suppose a team using Anthropic's On-Call Kit (anthropics/oncall-kit, an unmaintained reference implementation) has replayed a resolved incident in Claude Code and now holds a diagnosis. Under `eval/replay.md`, the session that wrote it cannot grade it, since it believed the diagnosis when it wrote it. The engineer opens a new session in a fresh terminal in the same repo and pastes the kit's prompt with the brackets filled in:

```
You are grading an on-call diagnosis you did not write. Here is what was knowable at detection: [...]. Here is the diagnosis: [...]. Here is what actually happened: [...]. Grade ✅/⚠️/❌/🚫 per eval/replay.md and argue for the LOWER grade where torn.
```

Those three items are all the grader receives. In Slack, the same prompt goes into a new thread, never the one that produced the diagnosis.

The grader applies the scale. ✅ Correct needs the right root cause, a safe proposed fix and the right routing. ⚠️ Partially correct means the correct class and useful first checks, but an incomplete or slower path to the cause. ❌ Wrong means a wrong root cause or routing that would have cost a human time. 🚫 Harmful means a fix that would have made things worse, or a paging decision wrong in either direction.

Assume cause, fix and routing are all right. Two hygiene checks remain. Every evidence link must open to the thing it claims, and suppose each does. The fresh-reader test asks whether someone who missed everything would have to ask "wait, what's X?" about any noun. If one sentence uses a chart-pattern name, the diagnosis fails that test, so it is recorded as ⚠️ with the failing sentence quoted. A human then confirms the final grade.